**I thought a hillclimb variant stored a single patch. Why does mine have two lists under `diffs`?**

Each list compares against a different starting point. In a `hillclimb/v2` `state.json`, `diffs.incremental` compares variant vN with the one before it, vN-1, and comes from `change.patch`. `diffs.cumulative` compares vN with the baseline and is recomputed from snapshots. For `v3`, that means v3 against v2 and v3 against the baseline. Both lists hold the same kind of entry, a pair of strings:

```ts
diffs?: {
  incremental: [{ rel_path: string, unified_diff: string }],
  cumulative:  [{ rel_path: string, unified_diff: string }],
}
```

To explain the edit, fill in the variant's `change_rationale`. It is markdown, and `report.html` renders it above the diffs.